# Reviewer's Checklist: Five DCF Pitfalls

The initiating-coverage skill in the equity-research plugin of Anthropic's financial-services repository names five common pitfalls in discounted cash flow (DCF) work. Each check below pairs a pitfall from its `valuation-methodologies.md` file with the rule that a model should meet.

- **Is growth paid for?** Projecting high growth without corresponding capital expenditures (CapEx) and net working capital (NWC) double-counts growth. The reference separates growth CapEx, required for expansion, from maintenance CapEx, which sustains current operations and typically runs 2-4% of revenue. NWC is receivables plus inventory, minus payables. It is modeled as a % of revenue or in days (DSO, DIO, DPO), and any increase consumes cash.
- **Is terminal growth realistic?** It should not exceed long-term GDP growth. The perpetuity growth method, meant for companies with stable, mature growth, typically sets g at 2-3% in `Terminal Value = FCF(final year) × (1 + g) / (WACC - g)`.
- **Has cyclicality been handled?** Earnings of a cyclical business should be normalized.
- **Is the cash flow defined correctly?** The model should use unlevered free cash flow (UFCF), not net income. To reach it, multiply EBIT by (1 - Tax Rate) to get NOPAT (Net Operating Profit After Tax), add depreciation and amortization, then deduct capital expenditures and the increase in NWC.
- **Does the discount rate match the cash flows?** Assumptions must be consistent, and unlevered free cash flow is discounted at WACC, the weighted average cost of capital.